**Auto-fix for pull requests in Claude Code**

Auto-fix is a Claude Code cloud feature that has Claude watch a pull request and respond automatically when CI checks fail or reviewers leave comments. It has one prerequisite on the GitHub side: the Claude GitHub App must be installed on the repository that holds the pull request. If the app isn't there yet, install it from https://github.com/apps/claude before using auto-fix.